An executive assistant plans trips through an AI application and types the same long briefing every time: check the calendar, look at the saved airline preferences, then search flights. The developer who supports her wonders whether a saved template could point at those data sources and actions, or whether it's limited to fill-in-the-blank text.

Model Context Protocol (MCP) prompts fit this case. A prompt is a structured template that a server provides and a user invokes explicitly. Prompts can be context-aware, referencing available resources (read-only data) and tools (functions that the model calls) to create comprehensive workflows.

The developer can write a trip-planning prompt that refers to the resources `calendar://events/2027-06` and `travel://preferences/europe` and to the `searchFlights` tool. The assistant then selects that one prompt instead of retyping her briefing. Tools may still require her consent before they run.